**What does `stop_reason: "max_tokens"` mean when there's hardly any answer text?** My Claude Sonnet 5 agent is on default settings, and long jobs end mid-sentence.

**Answer:** The output hit `max_tokens`, a hard limit that counts thinking as well as response text. By default, Claude Sonnet 5 runs with adaptive thinking at `high` effort. On long tasks, thinking can consume a large share of the limit, and a tight value can leave you with a response that is almost all thinking followed by a truncated answer. Two changes resolve it: raise `max_tokens`, or drop the effort parameter to `medium`. Whenever you run Claude Sonnet 5 at `high`, `xhigh` or `max` effort, leave headroom in `max_tokens` for thinking and tool calls.